**We haven't written up our machine list for the claude-for-manufacturing plugin yet. What goes in the machine field when I describe a setup in a geometry estimate?**

Use the class as named. In the geometry estimate contract, a setup's `machine_class` is a class from `### Machining data` in the Plant context, and when `### Machining data` is absent the field holds the class as named instead.

Every entry in the `setups` list has four fields: `setup_seq`, `faces` (which faces are reached), `fixture_note` and `machine_class`. The contract marks `setups` as "Degrades", unlike the `operations` list, which is required and whose entries also carry a `setup_seq`.